**Working with test data in natural language**

Inspecting test runs, debugging flaky tests and managing manual testing through plain-language requests depends on connecting an AI coding agent to the test data. For TestDino (app.testdino.com), that connection runs through the TestDino MCP server, which ties Playwright, CI/CD and AI coding agents to the data. The official plugins and integrations that provide this are called TestDino Plugins. They are documented in testdino/README.md inside the anthropics/claude-plugins-community GitHub repository, and that README shows an MIT license.